The Slack × Claude Managed Agents app now lives in claude-quickstarts, but the last version of its code that lived in the `anthropics/claude-cookbooks` repository can still be located by commit. That commit is `a97b9a2`, and the code is in the `managed_agents/slack` directory. The app is an example for Claude Managed Agents, Anthropic's hosted runtime for stateful, tool-using agents. The README that replaced it in claude-cookbooks links to that commit.